**Design Note: Lifecycle of a Managed Agents Pair Under Terraform**

This note covers an agent and an environment for Claude Managed Agents, both managed through the Anthropic Terraform provider (beta).

**Division of roles.** The `anthropic_beta_agent` resource holds what the agent is: a model (`model = { id = "claude-opus-5-6" }`), a `system` prompt, and a `tools` list with `agent_toolset_20260401`. The `anthropic_beta_environment` resource, configured through `name`, `description` and `config`, determines where those tools execute. A session needs the ID of each, so the configuration outputs `anthropic_beta_agent.assistant.id` as `agent_id` and `anthropic_beta_environment.sandbox.id` as `environment_id`.

**Network coupling.** The design uses an isolated cloud container:

```hcl
config = {
  cloud = {
    networking = {
      limited = {
        allow_package_managers = true
      }
    }
  }
}
```

Only package registries and code hosts are reachable this way. The limit extends to web search and web fetch, which come back empty when no `allowed_hosts` are given. The agent's toolset therefore switches both off:

```hcl
tools = [
  {
    agent_toolset_20260401 = {
      configs = [
        { web_search = { enabled = false } },
        { web_fetch = { enabled = false } },
      ]
    }
  },
]
```

**Updates.** Each change to the agent resource yields a new server-side version. Anything that must stay on a particular one can pin it using the exported `version`.

**Teardown.** Removal takes two stages, since deletion protection defaults to on and makes `terraform destroy` stop with an error. Stage one sets `deletion_protection = false` in both blocks and runs `terraform apply`. Stage two runs `terraform destroy`, which archives the agent and deletes the environment.